**Q: I've built plenty of Bull workers. Am I right that the Zoom plugin's Recording Download Pipeline ends up with two layers of retries?**

You are. The Recording Download Pipeline example in the partner-built Zoom plugin (anthropics/knowledge-work-plugins) retries at the job level and again inside the job. Each recording file is added to the Bull queue with `attempts: 3` and an exponential backoff whose `delay` is 5000:

```javascript
await recordingQueue.add(
  { file, meetingUuid: uuid, topic },
  { attempts: 3, backoff: { type: 'exponential', delay: 5000 }}
);
```

The queue's handler then calls `downloadWithRetry`, which wraps the transfer to S3 in the `async-retry` package with its own `retries: 3` setting. The Bull job options therefore come on top of the retries that `async-retry` already performs within a single run of the job.